**Q: We're adding a Claude Approvals policy and the team likes Code Review's automatic reviews. What do we need so that they keep coming?**

Name the `claude/code_review` classifier in `.claude/approvals.yml`, in a rule that matches the files you want reviewed. Either list it under `advisory`, which runs it without making the rule depend on its answer, or read it in an `if`.

```yaml
  - purpose: "Review source changes."
    paths: ["src/**"]
    advisory: [claude/code_review]
    verdict: { claude: comments, seats: 1 }
```

If a rule that names a classifier has an `if` or is in observe mode (`mode: observe`), give that rule a `verdict`. With `claude/code_review` under `advisory`, you can be billed for a review at each push.